**Clearing out plugins that were only there as helpers**

Months ago Arjun, a data engineer, installed one Claude Code plugin that brought several others along as dependencies. He is removing it now in a nightly maintenance job and would like the extras gone too, without listing them himself.

Adding `--prune` to `claude plugin uninstall` also removes auto-installed dependencies that no remaining plugin needs. Pruning asks for confirmation, and `-y` or `--yes` skips that prompt. When stdin or stdout isn't a TTY, as in Arjun's unattended job, the flag is required with `--prune`:

```bash
claude plugin uninstall formatter@my-marketplace --prune -y
```

His other jobs read structured results through `--json`, but that option can't be combined with `--prune`. For this step he can use the exit code instead, which is `0` on success and `1` on failure.